Making a language model useful across many kinds of tasks takes work after its first round of training. In that first round, the model learns from a large body of text that carries no labels, and this stage is called pretraining. Refinement follows through two methods: further training on extra data, known as fine-tuning, and training guided by human rankings of example texts, known as RLHF (reinforcement learning from human feedback). Claude, built by Anthropic, rests on a large language model that received both kinds of refinement.